`onAuthenticationReturn()` and `onMeetingStatusChanged()` are callback methods of the Zoom Windows Meeting SDK, and the Zoom plugin's troubleshooting guide suggests setting Windows debugger breakpoints in them to verify that they are being called. Breakpoints that are never hit indicate a message loop issue. When they are hit but the code is wrong, the guide calls it a logic issue. Debug output inside a callback is another check it offers, such as printing the `AuthResult` value:

```cpp
void AuthServiceEventListener::onAuthenticationReturn(AuthResult ret) {
    std::cout << "[DEBUG] onAuthenticationReturn called! Code: " << ret << std::endl;
    // Your logic here
}
```